Suppose you need to make a change in a GitHub repository that isn't on your computer, and cloning it and preparing a development environment is work you'd like to skip. You can leave both steps undone. Claude Code can take on the change in a cloud session, a session hosted on cloud infrastructure, where the environment gets set up for you and nothing needs to be prepared on your own machine.